**Seeing every teammate's output at once**

Watching all members of a Claude Code agent team at the same time, and moving into one member's pane to work with it, calls for split-pane mode. That mode depends on tmux or iTerm2, and Windows users get it by running Claude Code and tmux under WSL. When neither tool is available, the teammates (the separate Claude Code sessions that the lead directs) can share your main terminal instead. This second option, which any terminal supports, is in-process mode. Agent teams are an experimental feature.